While reviewing Terraform output, Aisha sees a list with a single word in it where she expected the names of the geographies in which her Workspace may run inference. She wonders whether something was truncated.

Nothing is missing. In the Anthropic Terraform provider's `anthropic_workspace` data source, the nested `data_residency` attribute contains `allowed_inference_geos`, a read-only list of strings holding the permitted inference geo values. The value 'unrestricted' means all geos are allowed. Where the API gives the value "unrestricted", this attribute shows the one-element list `["unrestricted"]`.

Any check Aisha writes should therefore treat the attribute as a list, even in that case:

```hcl
output "all_geos_allowed" {
  value = contains(data.anthropic_workspace.team.data_residency.allowed_inference_geos, "unrestricted")
}
```